`claude purge` followed by a project path makes Claude Code print the full deletion plan and then ask once for confirmation.

```bash
claude purge ~/work/my-repo
```

For a plan with three items, the prompt reads `Delete 3 item(s) for /home/user/work/my-repo from this computer? This can't be undone. [y/N]`. The command deletes only if you answer `y`. Leave the path out to choose a project from an interactive list. When no state matches the path you gave, the command prints an error and exits with status 1.